A transit agency's timetable service runs on an older release of the Claude Java SDK. A schema class gets refused before any request leaves the machine, although the team has reason to think the API accepts that schema.

That mismatch can be real. For structured outputs, where Claude replies in JSON following a schema, the Java SDK validates the schema locally inside `outputConfig`, and the Claude API validates it again remotely. If the SDK version is outdated, local validation might reject a schema that remote validation accepts.

When such a compatibility issue appears, pass `JsonSchemaLocalValidation.NO` as the second argument. Here `Timetable` is the agency's own class:

```java
import com.anthropic.core.JsonSchemaLocalValidation;

// in the MessageCreateParams builder chain:
.outputConfig(Timetable.class, JsonSchemaLocalValidation.NO)
```

Only the SDK's local check is disabled. The API still validates the JSON schema when it receives the request.